# Look-alike MCP tunnel messages, compared

Some MCP tunnel messages in Claude Enterprise differ in wording and share a fix, while others resemble each other and need different fixes.

## Different words, one fix

**Limit of 10 tunnels reached** and **This organization already has the maximum number of tunnels it may create** are handled identically. An Owner and the person who runs the tunnel's stack remove an unused tunnel, or the Owner asks the Anthropic account team about the limit. Removal archives the tunnel permanently.

## Two limits, two risks

**Limit of 2 certificates reached** is cleared by revoking an unused certificate, again with the person who runs the stack. The damage from a mistake is immediate: installs that still use a revoked certificate authority (CA) see requests fail until an Owner adds it back or you replace it.

## Missing page or reduced page

If **Tunnels** is absent from **Organization settings** in claude.ai, or the link lands on some other settings page, verify that you're an Owner, that the organization is on the Enterprise plan, and that no compliance configuration rules tunnels out. When all of that holds, request access to MCP tunnels from the account team. If the page exists and offers only archiving and revoking, it's behaving as expected for an organization that has lost the use of tunnels.

## Two 403s from the setup component

`Permission denied` means that another API key was stored in place of the setup token, or that the plan or compliance configuration rules out tunnels. Run setup with a new token. `Tunnel management API is not enabled` goes to the account team, and so does a 400 for your organization's configuration.